Passing an identity check is a way for an end user to clear an enforcement action, a limit Anthropic placed on the entity behind a user profile, when the Claude platform's User Profiles API reports the next step as `"verify"`. Other values may be introduced later, and callers should treat any they don't know as `null`. The type that holds this value is `UserProfileEnforcementActionNextStep`.